**Q: Solo dev with a personal Claude Console account. Why can't I make an Admin API key? My company pays for the claude.ai Team plan, if that helps.**

An individual Claude Console account can't create an Admin API key, and the Team plan doesn't change that: the Admin API isn't available to organizations on the claude.ai Team plan.

There are two ways forward. You can set up an organization first, on the Organization settings page in the Claude Console at `platform.claude.com/settings/organization`. Or, if your company already has a Claude Console organization, you can use the Admin API with that one.

This matters for the beta Usage and Cost Analytics API too, because Console organizations call it with Admin API credentials.